**Code review: a Bash script that reports an RBAC Role's permissions**

The submitted script calls the Claude API's List RBAC Role Permissions endpoint for a Claude Enterprise organization, the only kind of organization with access to the RBAC (role-based access control) Roles API.

```bash
curl https://api.anthropic.com/v1/organizations/rbac_roles/$RBAC_ROLE_ID/permissions \
    -H "Authorization: Bearer $ANTHROPIC_API_KEY" > permissions.json
```

**Correct as written.** The method is GET and the role's ID is part of the URL path, which is where the endpoint expects it. Authentication is also right: the API key goes out as a bearer token in the `Authorization` header.

**Must fix: only one page is fetched.** The `limit` query parameter defaults to `20` items per page, so a role with more permissions than that would be under-reported. The script should check `has_more` in the response. When it is `true`, take the string in `next_page` and send it as the `page` query parameter:

```bash
curl "https://api.anthropic.com/v1/organizations/rbac_roles/$RBAC_ROLE_ID/permissions?page=eyJjdXJzb3IiOiAicmJhY19yb2xlXzAxIn0" \
    -H "Authorization: Bearer $ANTHROPIC_API_KEY"
```

The cursor shown is an example value. Use whichever one the previous response returned, treat it as opaque, and repeat until `has_more` is `false`.

**Note for the parsing step.** Each item in the `data` array has an `action`, a `resource` object and `"type": "rbac_role_permission"`. The item-level `type` is identical for every entry, so it cannot be used to sort permissions into groups. Branch on `resource.type` instead, since that field decides which identifier fields are present on the resource.